Melio's plugin for Claude lets a user line up a single payment or pay several bills at once across vendors. The work is divided between Claude and the user: Claude prepares each payment, and the user then reviews and confirms it in Melio. That review and confirmation happen before any money moves, for one payment or for several.